A screenshot saved next to a C# program travels to the Claude API as base64 text inside the request. Getting there takes three steps: read the bytes with `File.ReadAllBytes`, encode them with `Convert.ToBase64String`, and state the format, which is `MediaType.ImagePng` for a PNG. The encoded string and the format then become the `Data` and `MediaType` of a `Base64ImageSource`.

```csharp
byte[] bytes = File.ReadAllBytes("screenshot.png");
string encoded = Convert.ToBase64String(bytes);

var source = new Base64ImageSource { Data = encoded, MediaType = MediaType.ImagePng };
```